"Can it detect the change you're after" is the group of eval health checks that asks whether an eval for a Claude API application carries enough signal for the decision at hand. Task design checks raise a related question about the cases: whether the set as a whole can distinguish between the systems being compared. Task design also covers what each case is asking and what counts as a correct answer.